**Q: All our Claude Desktop traffic goes through our LLM gateway, so I assume its logs already give us a complete audit trail?**

They don't. With Claude Desktop on 3P (the deployment that routes inference through a provider you configure), an LLM gateway sees model requests and responses. It doesn't see session events recorded on the device, such as permission decisions. Decide what you need to capture before rollout.

The app also has an OpenTelemetry export to your own collector, which sends only metadata by default. To include the shell commands Claude runs in that export, add `toolDetails` to the `otlpContentCapture` setting. Long commands are shortened in the export, so you may not get their full text.